A nightly job at a construction company assigns new hires to access groups in Claude Enterprise. When a request fails, the job prints only "400" or "403", and Luis, who is on call, cannot tell what went wrong.

The job calls the Claude API's Add RBAC Group Member endpoint (`POST /v1/organizations/rbac_groups/{rbac_group_id}/members`), which adds a User to an RBAC Group. That endpoint puts its specific error code in the response body, at `error.details.error_code`. Luis should log that value beside the status. The codes are `rbac_group_grants_owner_access` and `rbac_group_owner_access_unconfirmed` with status 400, and `sandbox_egress_restricted` with status 403.

His handler also needs a fallback branch, because this method, like any other in the Claude API, can return the general HTTP errors as well. The endpoint is available to Claude Enterprise organizations only.